`/close-month`, `/pay-the-bills`, `/plan-payroll` and `/tax-prep` are the four commands in Anthropic's Small Business plugin that need a ledger to start. A ledger means any of MYOB, NetSuite, QuickBooks, Xero or Zoho Books. `/close-month` needs nothing more. `/pay-the-bills` also needs Mail, meaning Gmail or Microsoft 365. `/plan-payroll` uses Gusto or QuickBooks Payroll for its timesheet leg. For `/tax-prep`, the tax math runs only for a US business.